A county health planner in Ohio keeps switching between several federal dashboards to answer one question from her commissioners, and the numbers never seem to line up across them. She already works in Claude and wants a single place to ask about US health data that has been brought into a consistent form. PopHIVE fits that need. It is a plugin listed in the Claude marketplace at claude.com/marketplace/plugins/pophive, and it provides harmonized US public health surveillance data from the Yale School of Public Health. The listing sums it up as "Yale's harmonized US public health surveillance data." To start using it, she opens that marketplace page and selects Add to Claude.